**Pruning Claude Tag memory**

Claude Tag memory, the notes Claude keeps for a Slack channel, can go out of date. Entries written weeks ago may describe a repository, owner or convention that no longer exists. To clear them, ask Claude in the channel to review its memory and drop the entries that no longer apply. For ongoing upkeep, set up a routine that repeats the review on a schedule; weekly works well.